Tidying up a climbing-gym membership backend, a developer moves the code that starts spending-capped agent runs into its own Rust file. She tries to gather all five type names under a single module path at the top and wonders whether they really live together.

They do not. Creating a Claude Managed Agents session (beta) with a budget in the Anthropic Rust SDK draws on two modules:

```rust
use anthropic::types::beta::sessions::{
    BetaManagedAgentsBudget, BetaManagedAgentsSessionAsyncToolsParams, SessionCreateParams,
};
use anthropic::types::beta::{BetaCurrency, BetaMonetaryAmount};
```

The session types, `SessionCreateParams`, `BetaManagedAgentsBudget` and `BetaManagedAgentsSessionAsyncToolsParams`, come from `anthropic::types::beta::sessions`. The two money types, `BetaMonetaryAmount` and `BetaCurrency`, sit one level up in `anthropic::types::beta`. The money types build the cap, whose amount is a string of cents ("500" is $5), and `BetaManagedAgentsBudget::limit(...)` turns it into the budget given to `.budget(...)` when the session is created.